A site reliability engineer at an online shop has a mixed list for the week: review how pages are cached, clear outdated content, and check the security settings of the shop's Fastly service. He wonders which add-on would prepare his coding agent for such general questions about the platform.

The fitting piece is the Fastly platform knowledge skill, one of six skills in the Fastly Agent Toolkit, a plugin that Fastly makes for the Claude plugin marketplace. This skill covers services, caching, WAF, TLS, DDoS, purging and API usage. It provides curated reference documentation that the agent consults on Fastly projects. Once he has installed it, the skill activates automatically based on context. A prompt that Fastly's listing suggests is "Configure a new Fastly service with caching and WAF rules".